**I'm joining `mcp_server_id` from connector request events to the `id` in our connectors list. Those are the same identifier, aren't they?**

No, they identify different things. In the Compliance API's Activity Feed, the `mcp_server_id` on an `admin_connector_request_resolved` activity points to the directory connector that the request concerned. It is not the `id` of one of your organization's connectors, so don't use it as `{connector_id}` in `GET /v1/organizations/connectors/{connector_id}`.

There is a second catch. When the decision was made in claude.ai, `mcp_server_id` can hold an older identifier, so your matching code should allow for that. The connectors endpoint is part of the Admin API's Connectors API, in beta for Claude Enterprise and not available to organizations with HIPAA readiness enabled.